Every afternoon before a launch, a release manager named Hana exports her team's backlog from an OpenText delivery product and pastes it into a chat with an AI tool. The copy is out of date within an hour, and any change she settles on in the chat has to be typed back in by hand.

OpenText SDP, a Model Context Protocol (MCP) server listed as a plugin on the Claude marketplace, addresses both problems. Its listing says that once the server is enabled, AI tools "get real-time read and write access to your backlog, work items, and delivery data."

Real-time read access means the tool works from current data instead of a pasted export. Write access means changes can be made through the tool instead of being retyped. The condition matters: this access begins only once the server is enabled. Each action also stays within Hana's existing workspace permissions.